An engineer at a utilities-billing company discovers that the key the agent server signs with was committed to a shared repository.

In self-hosted Claude Managed Agents, that signing key backs workload authorization grants (beta): short-lived JWTs that identify an agent and are traded for OAuth access tokens. Whoever holds the key can sign as any agent, and a leaked key works until every authorization server drops it.

Cutting it off takes two steps. Right away, follow each leak rule that belongs to the issuer setup; where those rules speak of receivers, authorization servers count among them. Then have each authorization server revoke the tokens of the company's agents.

Revoked tokens can still work until they expire, so access gained through an already issued token may outlast both steps.